# Design note: surviving a closed connection between Claude Code and an MCP server

**Context.** Our Model Context Protocol (MCP) server is an HTTP server used from Claude Code. A connection can close while a tool call is still pending, and a call that Claude Code doesn't repeat can fail with `connection closed before the tool call was answered`.

**What Claude Code offers.** It can repeat a pending call once, on a new connection. This applies to HTTP servers and to claude.ai connectors. The server's part is to declare which tools are safe to call twice.

**How we declare it.** Each tool's `tools/list` entry can carry `annotations`. Setting either of these to `true` marks the tool:

| Annotation | Use it when | Additional effect |
|---|---|---|
| `readOnlyHint` | The tool changes nothing | Claude Code runs its calls in parallel with other read-only calls |
| `idempotentHint` | The tool can change something, and repeating it with the same arguments is safe | Not applicable |

**Decisions.**

- Lookups that modify nothing get `readOnlyHint`. They become repeatable and gain parallel execution.
- `set_issue_status` gets `idempotentHint`, because setting the same status twice leaves the issue in the same state:

```json
{
  "name": "set_issue_status",
  "annotations": {
    "idempotentHint": true
  }
}
```

- A tool that creates a new record on each call gets neither annotation, since a second call would create a duplicate.

**Accepted limit.** Claude Code repeats a call only once, so the annotations cover one closed connection per call.